**Worked example: moving a research agent from Google-managed Google Cloud to Anthropic-hosted Foundry**

A team runs a research agent on Claude Models on Google Cloud (Google managed) and plans to move it to Microsoft Foundry (hosted on Anthropic). The agent depends on interleaved thinking, meaning that Claude reasons after each tool result and adjusts its plan. It uses Claude Opus 4.7 for long searches, Claude Sonnet 5.5 for summaries and Claude Haiku 4.5 for quick lookups. Does the feature survive the move?

*Step 1: the API.* On both platforms, the Messages API is the only API listed as supporting interleaved thinking. The same is true of Microsoft Foundry (hosted on Azure). The agent already calls the Messages API, so it passes this check.

*Step 2: the main models.* The two platforms share one list of 17 models with Available status:

* Claude Fable 5.2, Claude Fable 5.1 and Claude Fable 5
* Claude Mythos 5.2, Claude Mythos 5.1 and Claude Mythos 5
* Claude Opus 5.6, Claude Opus 5.5, Claude Opus 5, Claude Opus 4.8, Claude Opus 4.7 and Claude Opus 4.6
* Claude Sonnet 5.6, Claude Sonnet 5.5, Claude Sonnet 5 and Claude Sonnet 4.6
* Claude Haiku 5.5

Claude Opus 4.7 and Claude Sonnet 5.5 both appear, so they keep interleaved thinking after the move.

*Step 3: the lookup model.* Claude Haiku 4.5 is absent from that list. Like Claude Opus 4.5, it has Beta status on both platforms and interleaves only with the deprecated extended thinking and the beta. The move doesn't lift that condition. To leave the beta behind, the team could switch lookups to Claude Haiku 5.5.